**How to set the Bedrock endpoint and the async executor in the Anthropic Java SDK**

Two settings added in November 2026 control where an Anthropic Java SDK client sends Amazon Bedrock requests and where it runs asynchronous work.

**1. Choose the endpoint (version 3.13.0, 2026-11-23, or later).** `BedrockBackend` is the SDK class that directs requests to Amazon Bedrock. Until this release it had one fixed destination, `https://bedrock-runtime.<region>.amazonaws.com`. To reach another address, such as a VPC interface endpoint, set the base URL on the builder:

```java
BedrockBackend.builder().baseUrl("https://<your-endpoint-host>")
```

Alternatively, export an environment variable. This route works together with `fromEnv()`:

```sh
export ANTHROPIC_BEDROCK_BASE_URL="https://<your-endpoint-host>"
```

Keep the region configured correctly in both cases. A custom URL changes the destination, while each request is still signed for the configured region.

**2. Decide whether the default executor fits (version 3.12.0, 2026-11-20, or later).** That release gave async requests, and the callbacks chained onto their futures, a dedicated pool capped at 64 threads, replacing the earlier use of the HTTP client's threads or the common pool. When every thread in the pool is busy, the submitting thread performs the work, and this may be the thread that issued the call.

**3. Replace the executor if callbacks block.** An application whose callbacks wait on slow operations should pass an executor of its own with the `completionExecutor` client option, which arrived in the same 3.12.0 release.